`worker` is the container in which you run `tar` to archive a sandbox's workspace in a Kubernetes deployment of self-hosted Claude Managed Agents. Select it with `-c worker`, put the environment's namespace after `-n`, and set `$SANDBOX` to the sandbox's name. The contents of `/workspace` are written to a local file named after the sandbox.

```bash
SANDBOX=<sandbox-name>
kubectl -n cma exec "$SANDBOX" -c worker -- tar -C /workspace -cf - . > "$SANDBOX.tar"
```

An agent wrote those files, so handle the archive as untrusted.